**Welcome note for a developer taking over the conversation service**

You are inheriting a service on the Claude API that uses background compaction, a beta feature (`compact-2026-09-04`) also called async compaction. Compaction means asking Claude for a summary, returned as a compaction block, that replaces older messages. In the regular compaction loop the conversation waits for that summary. We chose the background pattern because our users shouldn't have to wait. The summary request runs next to the chat, the chat carries on with its full history, and the block goes in once it arrives.

Please protect these habits whenever you change code that runs while a summary is outstanding:

- New turns go on the end of the full history.
- Messages already in the history stay exactly as they are.
- A second compaction request waits until the first has been swapped in or has failed.

You will be tempted to raise the trigger threshold so that compaction happens less often. Be careful with that change. Nothing shrinks until the swap, so the context window needs spare room for every turn that arrives while the summary is being written. The summary call also uses our rate limits like any other request, and for as long as it runs the service has two requests open at the same time.

The last thing to know is the exit path. A session can end while the summary is still on its way, and leaving at that point would lose it. Our Python code waits for the result and applies it before saving or resuming the conversation:

```python
if pending is not None:
    swap_in(history, pending.result(), sent)
executor.shutdown()
```

Here `pending` is the future for the compaction call, `sent` is the number of messages it carried, and `swap_in` puts the block in place of those messages.